**Which Claude marketplace tools mention SuiteQL for NetSuite**

Two of the 17 tools that connect Claude to NetSuite have SuiteQL in their names, one for running custom SuiteQL and one for getting its metadata:

```
ns_runCustomSuiteQL
ns_getSuiteQLMetadata
```

Both are found in the Claude marketplace listing titled NetSuite, at claude.com/marketplace/plugins/oracle-netsuite, and both use the `ns_` prefix common to every tool on that page.